**Are `url`, `format` and `model_map` really the only gateway options? That seems thin.**

They aren't the whole list. The sample gateway configurations for a self-hosted Claude Managed Agents server show `url`, `format` and `model_map` inside the `gateway` block, plus a `credentials` block for the gateway's key or token. The gateway has other settings beyond those, and `streaming` is one of them. There is also an `inference.headers` setting. The Configuration reference for the self-hosted server lists the gateway's other settings and `inference.headers`, so check there when the samples for `anthropic-messages`, `bedrock-invoke` or `vertex-raw-predict` don't cover what your gateway requires.